A third-year associate at a commercial litigation firm has a short gap before a call and wants to know how long setting up Anthropic's claude-for-legal litigation-legal plugin for her case will take, and what to have ready.

The firm-associate path of the `/cold-start-interview` skill, the interview that writes the practice profile, has four parts: Part A, the matter (2 min); Part B, the theory (3–4 min); Part C, seed documents, meaning examples of the firm's work (3–4 min); and Part D, document review setup (1–2 min). For Part A she needs the matter name, client, case number and court, her side (plaintiff or defendant), the partner and senior associate, the stage (pleadings, discovery, summary judgment or trial prep) and key dates coming up. The partner question is skipped for solo or small practices without hierarchy.